**How do I run the tests for the computer-use-best-practices project in claude-quickstarts?**

Use pytest, invoked as a Python module:

```bash
python -m pytest
```

That one command runs the test suite of computer-use-best-practices, the computer and browser use reference implementation in Anthropic's anthropics/claude-quickstarts GitHub repository. The project targets macOS only and runs locally without Docker. Anthropic intends it to be read, understood and modified for your own use case, and says it should not be imported as a library or treated as a production-ready SDK. After you change a tool or the sampling loop, `python -m pytest` is the command for checking your copy against the project's tests.